**Q: I have lots of Claude Code plugins enabled but rarely use most of them. They cost nothing unless I call them, correct?**

That's not correct. An enabled plugin is part of every Claude Code session, including sessions where you never touch it. For each skill, agent, and command in the plugin that Claude can invoke on its own, the name and description sit in Claude's context on every turn, so that Claude knows the item exists. Those tokens count toward your usage and leave less room in the context window, even when nothing from the plugin runs. Only names and descriptions are carried this way; the full text of a skill or agent loads when it's used. You can disable plugins you rarely need with `/plugin`.